Suppose a plugin listed in Anthropic's directory moves to a different GitHub repository or to a different folder. The existing submission can't be updated to follow it, because a submission's repository and folder can't be changed after submitting. To list the plugin from its new location, go to the developer portal at claude.ai/directory/manage and create a new submission with **Submit new**.